The classification prompt template in the Claude Cookbook guide "Classification with Claude" (May 19, 2024) defines the structure and format of each prompt sent to the model, which is `claude-haiku-5-5` in the guide's Python code. It incorporates three elements. The first is the user query, here an insurance support ticket. The second is the class definitions, which describe what each category covers. The third is a set of relevant examples retrieved from a vector database that holds embeddings of the training data.